**Our hosted browser vendor offers session recordings for replay. Anything to think about before turning that on for Claude runs?**

A recording is one more copy of everything Claude saw and typed during the session, and the provider's retention terms govern it. Read those terms with that content in mind.

While you're setting up the hosted browser for the Claude SDK browser toolset (beta, Python and TypeScript), look after two secrets as well. One is the provider's API key. The other is the session's connection URL, which is easy to overlook but can contain a key. Keep both out of your logs, out of tool results, and out of error text.